**Governance briefing: controls, evidence and approvers in the AI-native SDLC playbook**

This briefing covers three plays from Anthropic's AI-native SDLC playbook (Louis Claxton, August 21, 2026) and who holds authority in each.

**Feedback loop (Claude verifying its own work).** Two things are enforced. A task must be verified before it is reported done, and the agent may not edit test files while making a fix. An organization that wants these guaranteed implements both as hooks. Evidence comes from the toolchain, in the form of the literal `make test` output, the build log or the screenshot diff that Claude ran and pasted. It is recorded in two places: the session transcript, forwarded to the organization's observability stack by the OpenTelemetry export, and the PR's check run, where the reviewer and any later auditor can see it. The approver is the code owner reviewing the PR, who can give attention to intent and risk.

**Continuous evals (regression tests for agent configuration).** CLAUDE.md, skills and hooks steer the agent, so a change to any of them triggers a non-interactive run of the eval suite in CI, in addition to scheduled runs. A merge check enforces the pass-rate threshold, and a skill change that drops the rate is reviewed before merging. Runs are logged for comparison over time. The team that owns the configuration change approves it.

**PR review by Claude.** Findings cannot by themselves approve a PR or block one, and a code owner's approval is still required by branch protection. If a platform engineer wants merges gated on findings, the check run publishes severity counts as a machine-readable tally that can be read for that purpose.